**My MCP server recognizes an older protocol version, but we decided not to support it. Should I handle that differently from a version string I've never seen?**

No, both cases get the same treatment in Model Context Protocol (MCP) revision `2026-07-28`. Whenever a server does not implement the version that a request declares, it MUST respond with an `UnsupportedProtocolVersionError`, and that error lists the versions the server does support. It makes no difference whether the version is unknown to your server or is a known one that you deliberately left out. The list matters to the client, which SHOULD pick a mutually supported version from it and retry, or show the user an error if no compatible version exists.